Several helpers write product descriptions in parallel for a furniture marketplace, inside one multiagent Claude Managed Agents session with a spending cap. The helpers fall silent, yet the session-level reason does not mention the cap, and the developer suspects a bug.

The webhook `session.thread_idled` fires for child threads only. It means that a subagent thread is waiting for input, or that it paused because the session reached its budget cap. When the whole session pauses at the cap, a `session.status_idled` webhook fires as well, and the `session.status_idle` event in the session's stream carries `stop_reason: budget_reached`.

An exception explains the marketplace's case. If another thread is waiting on a tool ask, that ask outranks the cap at the session level, so `budget_reached` is not the session-level reason. The handler cannot rule out the cap from that value alone; subscribing to `session.budget_reached` adds a dedicated signal.